Which hosting options keep every door open? A startup making a study tool for pilots asks this before choosing where to run Claude. Today it sends aircraft handbooks in single question-and-answer calls. Next year it wants an agent that works through those handbooks, and it would prefer not to be tied to embedding encoded file contents in each request.

Three platforms match that wish list: the Claude API, Claude Platform on AWS, and Claude Models on Google Cloud (Anthropic managed). On each of them, PDF support is available for all models, in the Messages API as well as in Managed Agents, and no base64-only restriction is listed.

Similar names carry different terms. Amazon Bedrock covers both APIs but accepts base64 sources only. Amazon Bedrock (bedrock-runtime) and Claude Models on Google Cloud (Google managed) list only the Messages API, also with base64 sources only.